An appended `role: "system"` entry in `messages`, known as a mid-conversation system message, adds an instruction to a Claude Messages API conversation at the point where it becomes relevant. Everything before it stays as it was, so the cached prefix is unchanged and the next request still reads it from the prompt cache. On supported models such as `claude-opus-5-6`, the text is applied as a system instruction and not as ordinary user text. For an instruction discovered partway through a session, this beats editing the top-level `system` field, which invalidates the cache for everything after it.